**Adding, browsing and removing files on Claude Platform**

Getting a file onto Claude Platform takes a `POST` to `/v1/files`, an operation the Files API calls UploadFile. Seeing which files exist takes a `GET` on that same `/v1/files` path, named ListFiles. Once a file is no longer wanted, `DELETE /v1/files/{file_id}` removes it, and this is DeleteFile. None of these Files API requests needs a beta header, since the API has left beta.